**Who receives thumbs up / thumbs down ratings from Team and Enterprise members**

A member of a Claude organization on the Team or Enterprise plan might wonder who receives a thumbs up or thumbs down rating. The answer is Anthropic: these ratings are the way members submit feedback to Anthropic. An organization has a say in this, since its Primary Owner and Owners can manage members' ability to send such feedback by changing the "Rate chats" setting.